**If I exclude a folder in our monorepo's Claude Security Project, Claude never reads it, right?**

That's not how exclusion works. Claude can still trace logic and pull context from across the broader codebase when it needs to, and that includes excluded folders. The settings serve a different purpose. For large repositories and monorepos, setting a folder scope on each repository and excluding folders you don't need covered narrows the scope, which increases determinism and focuses Claude's attention. Treat them as a way to direct coverage, not as a way to hide code. Claude Security is a beta feature in Claude.ai for Claude Enterprise accounts.